**Is there a way to get Korean music charts and recommendations through Claude?**

Yes, the Claude marketplace lists a plugin called Melon for this. Its tagline is "Browse music charts & your personalized music picks." With the Melon plugin, you can explore a variety of Melon charts, receive music recommendations personalized to you, and find out about your own listening habits, all in one place. It also handles playback: you can play songs directly in the Melon app. The listing has an "Add to Claude" link for adding the plugin. One condition to know before you start is that, according to the listing, the service is currently available in Korean only.